Runtime code for a scheduled Claude Managed Agents deployment (beta) has three pieces and no session loop, since there is no per-run kickoff to send. The first is a manual trigger, which allows testing right away and doubles as the smoke test:

```
POST /v1/deployments/{id}/run
```

The second is a fetch helper that reads the latest `deployment_runs` entry, takes its `session_id`, and uses it for the Console URL and for `files.list(scope_id=session_id)`, which lists artifacts. The third handles paused tool calls.